The Coding Standards of the Computer Use Demo, in Anthropic's `anthropics/claude-quickstarts` repository, set several style rules for contributed code. Variables and functions get clear, descriptive names. Python code follows the PEP 8 style guidelines, and all Python functions carry type hints. Functions stay focused and single-purpose. On comments, the rule reads: "Avoid inline comments - code should be self-documenting."